**Listing Managed Agents sessions on Amazon Bedrock**

Among the beta endpoints of the Claude API is List Sessions, which enumerates Managed Agents sessions on Amazon Bedrock. It is a `GET` request to `/anthropic/v1/sessions`. Two headers, `anthropic-version` and `anthropic-beta`, are accepted, and both are optional. A basic call with curl, signed with AWS credentials, looks like this:

```bash
curl https://bedrock.$AWS_REGION.amazonaws.com/anthropic/v1/sessions \
    -H 'anthropic-version: 2026-10-21' \
    -H 'anthropic-beta: managed-agents-2026-04-01' \
    --aws-sigv4 "aws:amz:$AWS_REGION:bedrock" \
    --user "$AWS_ACCESS_KEY_ID:$AWS_SECRET_ACCESS_KEY" \
    -H "x-amz-security-token: $AWS_SESSION_TOKEN"
```

The response holds a `data` array of session list items alongside pagination cursors. Every item is tagged `type: "session"` and identified by an `id` that starts with `sesn_` and is no longer than 64 characters. The remaining fields fall into a few groups:

- Origin: `agent` and `created_by_me`.
- Timestamps: `created_at`, `updated_at` and `archived_at`.
- State and label: `status` and `title`, where `title` stays null until one is set.
- Attachments and identity in AWS: `resources` and `resource_arn`.
- Consumption: `usage`.

Two of these are easy to misread. The `resource_arn` field names the session itself. It is not the ARN (Amazon Resource Name) of an IAM role, its value never changes, and a session that was created without one reports null.

The `usage` field is a running total over all turns of the session rather than a figure for the latest turn. In a list response it carries just two counters, `input_tokens` for tokens consumed and `output_tokens` for tokens generated. The whole field can be null, so code that reads it has to check before looking inside.